**Keeping rendered MCP SEP pages current**

The pages in `docs/seps/` of the Model Context Protocol (MCP) repository are rendered from the Specification Enhancement Proposal (SEP) files in `seps/`. To find out whether those pages are up to date, a contributor runs:

```bash
npm run check:seps
```

To produce the rendered pages from the SEP files, the command is:

```bash
npm run generate:seps
```

An author who wants a worked example of a Standards Track SEP that reached Final can read SEP-2567.